**`MCP::Server::Transports::StdioTransport` in the MCP Ruby SDK**

`MCP::Server::Transports::StdioTransport` runs a Ruby Model Context Protocol (MCP) server over stdio, meaning standard input and output. Its constructor takes the server object created with `MCP::Server.new`, and calling `open` on the resulting transport starts it. In the weather server tutorial these two lines come last, right after the server has been initialized with its tools:

```ruby
transport = MCP::Server::Transports::StdioTransport.new(server)
transport.open
```